**Q: What does an NDA need to get GREEN from triage-nda?**

GREEN means standard approval in the `triage-nda` skill of Anthropic's legal plugin (knowledge-work-plugins repository). All ten conditions must be true:

- The NDA is mutual, or unilateral in the appropriate direction.
- All standard carveouts (exclusions such as public knowledge and independent development) are present.
- The term is 1-3 years, with survival of 2-5 years.
- There are no non-solicitation, non-compete, or exclusivity provisions.
- There is no residuals clause, or it is narrowly scoped.
- The governing law jurisdiction is reasonable.
- Remedies are standard, with no liquidated damages.
- Permitted disclosures include employees, contractors, and advisors.
- Return/destruction provisions include a retention exception for legal/compliance.
- The definition of confidential information is reasonably scoped.